Four outcomes are possible for a request inside a Claude API Message Batch: it succeeded, errored, was canceled or expired. The Ruby SDK represents them as the Symbols `:succeeded`, `:errored`, `:canceled` and `:expired`. Code that iterates over `results_streaming` finds the outcome in `entry.result.type` and usually switches on it with `case`.

```ruby
client.messages.batches.results_streaming(batch.id).each do |entry|
  case entry.result.type
  when :succeeded then puts "#{entry.custom_id}: has a message"
  when :errored then puts "#{entry.custom_id}: failed"
  when :canceled, :expired then puts "#{entry.custom_id}: #{entry.result.type}"
  end
end
```